Priya manages IT for a logistics company on a Claude Enterprise plan. One analyst has nearly used up her monthly allowance and has asked for more, and Priya wants to grant it from a script and close the ask in the same step. The Claude Enterprise Admin API handles this. It is in public beta for Enterprise organizations with usage credits enabled, and a spend limit there caps a member's usage credit spending over a recurring period.

Priya calls `POST /v1/organizations/spend_limit_increase_requests/{spend_limit_increase_request_id}/approve`. The call writes a per-user spend limit at the `amount` she supplies and moves the pending request to `approved`. The member's request carries no requested figure, so Priya chooses the number herself. Her Admin API key needs the `write:spend_limits` scope. Setting a limit directly with `POST /v1/organizations/spend_limits` would leave the request pending.